**The uncapped stretch of a Claude model × effort search**

An eval-driven Claude cost search prunes cells against the cost of its incumbent, a cell that has passed the quality floor. Before the first pass no such cell exists, so moving to higher effort along the top model row has no cost ceiling. That exposure is the price of testing whether the top tier can pass at all. The first test itself stays bounded, being the top tier's least expensive cell, known in the staircase walk as the entry probe.